Get Service Account Workspace Member (`GET /v1/organizations/workspaces/{workspace_id}/service_accounts/{service_account_id}`) is the Claude API endpoint for reading a service account's membership in a workspace, and it treats archived resources as errors. If the workspace is archived, the endpoint returns status 400. If the service account is archived, it returns status 404. The status code therefore depends on which of the two resources has been archived.